Scoping a request, running several threads in parallel, reviewing their output, and putting the pieces together are tasks that Claude takes on once a user has described the goal. Anthropic summarized the arrangement as "Describe what needs to get done and Claude manages the work." The feature that works this way is the redesigned project in Claude Code, which entered beta on September 17, 2026.